Telling a malformed batch request from a server-side failure depends on reading the right `type` field. For an `"errored"` Claude Message Batch result in the TypeScript SDK, the relevant one is two `error` properties down, on `result.result.error.error`. A value of `"invalid_request_error"` there means validation failed, and other values are treated as server errors. With an `Anthropic` client and a created `messageBatch`:

```typescript
for await (const result of await client.messages.batches.results(messageBatch.id)) {
  if (result.result.type !== "errored") continue;
  const apiError = result.result.error.error;
  const isValidation = apiError.type === "invalid_request_error";
  console.log(result.custom_id, isValidation ? "validation" : "server");
}
```